**A plugin with no Uninstall option that keeps coming back**

A user of Claude Desktop on 3P may notice an organization plugin that appeared by itself and offers no **Uninstall** choice. Even if their copy is removed, it returns the next time the app syncs, which is at launch or at the start of a session. This comes from the administrator's manifest for a plugin in the system-wide `org-plugins/` folder: its `.claude-plugin/plugin.json` sets `installationPreference` to `"required"`.

```json
{
  "name": "code-reviewer",
  "version": "1.0.0",
  "description": "Internal code review assistant",
  "installationPreference": "required"
}
```